**Q: Sorting Drive file listings: what keys exist, and can I use more than one?**

You can use several. The `orderBy` param on `GET /files` in the Google Drive API v3 accepts eleven keys, as listed by the google-drive-api skill in anthropics/claude-tag-plugins: `createdTime`, `folder`, `modifiedByMeTime`, `modifiedTime`, `name`, `name_natural`, `quotaBytesUsed`, `recency`, `sharedWithMeTime`, `starred` and `viewedByMeTime`. Append ` desc` (a space, then `desc`) to a key for descending order, and separate multiple keys with commas:

```
folder,modifiedTime desc,name
```

That value uses three keys, `folder`, `modifiedTime` and `name`, and only `modifiedTime` is marked as descending.